Seeing which MCP (Model Context Protocol) server Claude Code called, which tool it used, and which arguments it passed takes two pieces of telemetry configuration. One is the OpenTelemetry logs exporter, selected with `OTEL_LOGS_EXPORTER` once telemetry is on through `CLAUDE_CODE_ENABLE_TELEMETRY=1`. The other is the switch that adds call detail to the events. When both are set, structured MCP events report those details next to the standard identity attributes. That switch is the environment variable setting `OTEL_LOG_TOOL_DETAILS=1`.